Retained messages, meaning the original history you leave ahead of a `compaction` block because an async tool call was running, do three things under threshold compaction (beta) on the Claude API. They let the call accept its later `tool_result` blocks, whether the block contains a summary or not. They keep the call and its latest result visible to Claude. And when the block does contain a summary, they add little to input tokens: only that call and that result are counted from among them.